**Self-test: four problems on Agent Skills**

An Agent Skill is a directory with a `SKILL.md` file and optional bundled files that Claude uses when relevant. The problems assume a supported model such as `claude-opus-5-5` on the Claude API.

**Problem 1.** Six Skills are installed and none has been triggered. Roughly how many context tokens do they use?

*Answer:* About 600. Only Level 1 metadata, the `name` and `description` from the YAML frontmatter, is loaded at startup, at about 100 tokens per Skill. Triggering one Skill would add its Level 2 instructions, the `SKILL.md` body, at under 5k tokens. Level 3+ bundled resources add nothing until accessed.

**Problem 2.** Claude reads `reference.md` and runs `extract_fields.py` from the same Skill. What ends up in the context window?

*Answer:* The contents of `reference.md` and the output of `extract_fields.py`. Reading a reference file loads its text, while a script executes through bash and contributes its output alone.

**Problem 3.** A Skill bundles dozens of reference files and a large dataset. The task needs the sales schema. Is the Skill too big?

*Answer:* No. Bundled content has no practical limit, because a file that Claude doesn't read costs zero tokens. Claude loads the sales schema and leaves the other files on the filesystem.

**Problem 4.** An agent is equipped with Skills and with MCP servers. Are they hosted in the same place?

*Answer:* They aren't. Both appear in the agent configuration next to the core system prompt. Skill contents are stored in the file system of the agent's virtual machine, which has Bash, Python and Node.js, and the equipped MCP servers connect to remote MCP servers elsewhere on the internet.